DoorDash's Andy Fang told Boris Cherny on Office Hours that domain experts are still needed, in iOS for example, to look after parts of the architecture, memory management, latency and performance. A whole team does not have to be iOS experts, he said, and far fewer will do. Those experts can serve as gatekeepers who build agents to check for these things or write their architectural principles in MD (markdown) files, leaving many more people to work as generalists.